**If I drop `audience` from my Claude federation rule, will it accept Idira SWA tokens minted for some other service?**

No. A Workload Identity Federation rule without `audience` still checks for `https://api.anthropic.com`. The fix belongs in how you request the JWT-SVID, the short-lived token from Idira Secure Workload Access (SWA). If its decoded `aud` claim doesn't contain `https://api.anthropic.com`, request the token with the Anthropic audience. In Python with py-spiffe, and with `SPIFFE_ENDPOINT_SOCKET` pointing at the SWA Agent socket:

```python
from spiffe import JwtSource

with JwtSource() as source:
    svid = source.fetch_svid(audience={"https://api.anthropic.com"})
```

The `audience` argument is a set of strings. Ask for the Anthropic audience alone: a service whose audience is also listed in the JWT-SVID could present that token to Anthropic.